A custom tool in the TypeScript Agent SDK can tell MCP clients how it behaves, using `readOnlyHint`, `destructiveHint`, `idempotentHint` and `openWorldHint`, and can carry a display `title`. None of the five is required, and because they are only hints, a client should not base security decisions on them. They are passed to `tool()` in the `annotations` field of its `extras` argument. Their type comes from `@modelcontextprotocol/sdk/types.js` and is called `ToolAnnotations`.